**Q: I'd like my organization's user profiles listed alphabetically from the Claude API. I tried `order=name` and I don't think that's right.**

The field and the direction are separate parameters. On the beta List User Profiles endpoint, `GET /v1/user_profiles`, `order_by` selects the field to sort by: `created_at` (the default) or `name`. The `order` parameter sets the direction applied to that field: `asc` or `desc`, with `desc` as the default. Both are optional.

For ascending name order, set both:

```bash
curl "https://api.anthropic.com/v1/user_profiles?order_by=name&order=asc" \
    -H 'anthropic-version: 2026-10-21' \
    -H "Authorization: Bearer $ANTHROPIC_API_KEY"
```

Sending `order_by=name` alone sorts by name in descending order. With neither parameter, you get the newest profiles first.